"A rollout doesn't finish" is the troubleshooting case for a Helm pod that stays below `2/2` during a Claude Enterprise MCP tunnel connection check. The other failed results have their own follow-ups. "The tunnel client never connects" handles a repeated search that still finds no `relay authenticated` line. "The tunnel is at capacity" handles an `at capacity` line, unless it's an older line from a Helm pod that shows `2/2`. Adding the route is the follow-up for a missing route name. Research preview tunnels need release 3.0.0 or later.